# Five mistaken beliefs about the `ant` CLI

The Anthropic CLI (`ant`) offers the Claude API's resources as shell subcommands. Each belief below is followed by the actual behavior.

**"`--limit 10` returns at most ten results."** List commands paginate on their own, and `--limit` only tells the server how large each page is. To stop after ten results in total, pass `--max-items 10`.

**"The SDK can do things the CLI cannot, so sessions must go there."** Both tools hit the same API. Sessions and events (the data plane) suit the SDK, and agents, environments, skills, vaults and files (the control plane) suit `ant`, because of where each call belongs.

**"Exporting `ANTHROPIC_FOUNDRY_RESOURCE` switches `ant` to Microsoft Foundry."** That variable alone selects nothing. On `ant` 2.6.0 or later, Foundry is chosen by `ANTHROPIC_FOUNDRY_API_KEY`, `ANTHROPIC_FOUNDRY_AUTH_TOKEN` or the `--foundry-resource` flag.

**"A typo in `--profile` just falls through to another credential."** A profile is a stored set of settings and tokens. As of `ant` 2.17.0, naming a profile with `--profile <name>` makes the request fail if the profile is missing or not logged in. The exception is a credential supplied through `--api-key-stdin` or `--auth-token-stdin`.

**"Every SDK picks credentials exactly as `ant` does."** Current Anthropic SDKs use the CLI's order but leave out its platform steps. Older releases differ further: Python before 2.0, TypeScript before 1.0 and PHP before 1.0 consult the active profile earlier than Workload Identity Federation. TypeScript before 1.0 puts a `default` profile ahead of federation too.